A report claiming that prompt caching "saved" some amount on a Claude API application needs a measurement behind it, taken from a validation run on that application's workload. A figure computed beforehand from usage data and Anthropic's published expectations describes only what the lever might save at most. It helps order the work but proves nothing about the outcome. Estimates of this kind, the savings ceilings, remain planning numbers, and the validation measurements supply the results.